# Troubleshooting: TLS errors during Claude Code `/login` to a Claude apps gateway

Claude Code checks the gateway's TLS certificate when it connects and pins the fingerprint that the developer accepts at the trust prompt. Each `/login` message below points to its own cause.

**"Could not verify the gateway's TLS certificate" or `SELF_SIGNED_CERT_IN_CHAIN`.** A private certificate authority (CA) signed the gateway's chain, and the developer's machine doesn't trust it. The native binary and Node 22.15 or later read the OS trust store by default, a behavior governed by `CLAUDE_CODE_CERT_STORE`. When the CA is already in the OS store, get the developer onto a current runtime. Otherwise set `NODE_EXTRA_CA_CERTS` to the CA certificate PEM before launch. The first-connect fingerprint prompt still appears.

**`The gateway's TLS certificate changed during sign-in: it no longer matches the one you trusted`.** One of the sign-in requests landed on a server with a certificate other than the one accepted when `/login` began. Suspect replicas with different certificates behind one address, TLS interception on the path, or a rotation in mid-sign-in. Serve a single certificate for the hostname, restart the sign-in, and have the developer review the new certificate at the trust prompt.

**`Cloud gateway sign-in was not completed`, with a TLS certificate mismatch.** The browser step succeeded, but the first request afterward met a certificate that didn't match the pinned fingerprint, so Claude Code kept no gateway credential. Replicas with differing certificates and TLS interception are the usual causes. Serve one certificate for the hostname, for example by terminating TLS once at the ingress, and ask the developer to run `/login` again. If it differs from the pinned certificate, the trust prompt returns with a warning that the certificate changed.